**Code review: beta features in a Claude Opus 5 assistant**

The pull request changes a Messages API assistant so that it swaps tools during a conversation and uses server-side fallback, in which a refused request is passed to a fallback model. It sends this model and this one beta header:

```
"model": "claude-opus-5"

anthropic-beta: mid-conversation-tool-changes-2026-07-01
```

**Tool changes: approved.** That header is the right one for mid-conversation tool changes, which let you add or remove tools between turns while preserving the prompt cache. The beta launched on Claude Fable 5, Claude Mythos 5, Claude Opus 4.8 and Claude Opus 5, so `claude-opus-5` qualifies.

**Fallback: change requested.** The description says the `fallbacks` parameter will use its `"default"` mode, which applies Anthropic's recommended fallback models according to the refusal category. Server-side fallback is in beta, and `"default"` mode requires its own beta header, which is missing. Please send this value as well:

```
anthropic-beta: server-side-fallback-2026-07-01
```

**Effort: question.** The description proposes effort `max` for every call. Effort is the primary control for steering Claude Opus 5, and the model supports `low`, `medium`, `high`, `xhigh` and `max`. The highest level is meant for capability-critical work. Is every request in this assistant of that kind?

**Testing suggestion.** Compare effort levels in playground at platform.claude.com/playground, the Claude Console tool that was called Workbench until August 18, 2026. It supports every Messages API parameter and displays the full SDK request and the API response for each run. It also ships templates that demonstrate API features, code execution and web search among them.